A job that refers to an existing codebase and a reference document needs both available to the Claude Managed Agents session. The document is uploaded via the Files API and attached as `{type: "file", file_id, mount_path}`, and the agent can read it but not change it. The codebase is specified by URL, optionally with `mount_path` and `checkout`, and its token is provided when the session is set up. The resource type for the codebase is `github_repository`.